A Windows user who is working in CMD and wants Claude Code does not need to change shells, since CMD has its own installer:

```batch
curl -fsSL https://claude.ai/install.cmd -o install.cmd && install.cmd && del install.cmd
```

Moving to PowerShell also works. Find it by typing "PowerShell" into the Start menu search, then run `irm https://claude.ai/install.ps1 | iex` in the window that opens. What fails is mixing the two: pasting the PowerShell line into CMD installs nothing and produces the message `'irm' is not recognized`.